The QuickDesign CLI skill lays out a four-step flow for multi-segment videos. First, the user approves the plan summary. Second, Claude renders segment 1 only. Third, it shows that segment's video URL in the chat and calls `AskUserQuestion`, the tool for structured choices, with three options: "Looks good — render Segs 2..N", "Re-render Seg 1" and "Cancel the multi-segment plan". Fourth, and only when the user picks "Looks good", Claude renders segments 2..N in parallel, using the audio extracted from segment 1.